An agent with a handful of known tools, some of which might not be ready at startup, can avoid ever changing its tool list. Rebuilding the list each turn risks a mismatch on Claude models with preserved thinking, such as Claude Fable 5.2, whose thinking signatures record the tool set. Declaring everything ahead of the opening Claude API call, saving what went out and resending it each time removes that risk. The possibly unready entries are included from the start and flagged with `defer_loading: true`; at least one entry should remain unflagged.